**Our style guide lives in a memory store attached as `read_only` to a self-hosted Claude Managed Agents session. If the agent runs `sed` on it through `bash`, does the command fail?**

Not because of the flag. On a self-hosted sandbox, `read_only` stops changes from being uploaded to the store that Anthropic hosts. The SDK worker (`EnvironmentWorker` in Python, TypeScript or Go) downloads a copy under `/mnt/memory/`, and `bash` can rewrite that copy. Later tool calls in the same session read the altered text until the store next changes that memory. So the hosted style guide stays intact, while the agent may be working from its own edited version. To stop even local edits, disable `bash` or mount the memory path read-only.